**Mixed easy and hard traffic on Google Cloud**

Some workloads combine quick factual lookups with multistep problems, and a fixed amount of reasoning fits neither. Six Opus versions (Claude Opus 4.6, 4.7, 4.8, 5, 5.5 and 5.6), four Sonnet versions (Claude Sonnet 4.6, 5, 5.5 and 5.6), Claude Haiku 5.5, Claude Fable 5, 5.1 and 5.2, and Claude Mythos 5, 5.1 and 5.2 can size their reasoning to each Messages API request on Claude Models on Google Cloud (Google managed). The feature behind this is called adaptive thinking.